**Q: If Claude makes a quiz while Oak is connected, can I treat it as Oak-approved and hand it straight out?**

No. The Oak National Academy connector listing warns that Claude's outputs "are AI-generated and not endorsed by Oak." It also points out that Claude can draw on Oak's content but will not always do so. Oak places the judgment with the user, telling them: "You are the expert and know your pupils best." Its instruction is to check carefully that what you create is right for your pupils and your context, as you would with any resource. Review the quiz yourself before it goes to a class.